Legal, a plugin in the Claude marketplace, is built for four groups of users: commercial counsel, product counsel, privacy/compliance teams and litigation support teams. Its listing names these groups as the intended audience for what the plugin automates, which includes contract review, triage of non-disclosure agreements, compliance workflows, legal briefings and templated responses.